An inventory program holds records under IDs such as `MUG-7` and `SUP-2`, and Claude needs a way to request them through the Claude API. The Python program describes a lookup that takes one required string, `id`, and sends the description in the request as `tools=[get_record]`:

```python
get_record: ToolParam = {
    "name": "get_record",
    "description": "Get a product or supplier record by ID.",
    "input_schema": {
        "type": "object",
        "properties": {"id": {"type": "string"}},
        "required": ["id"],
    },
}
```

This dict of `name`, `description` and `input_schema` has the Python SDK type `ToolParam`.